**Q: I heard that only certain large vendors get to take part in the technical work on MCP. Can a solo developer like me join in?**

What you heard doesn't match the rule. The Model Context Protocol (MCP) Antitrust Policy states that technical participation in the project shall be open to all, and that includes a solo developer. One condition applies: participants have to comply with the provisions of the project's charter and its other governance documents. The policy makes participation subject only to that compliance, so it sets no separate test based on who you work for. Read the MCP project's charter and governance documents before you start, since those are the provisions your participation depends on.